Path-planning code for a warehouse robot simulator is hard to get right, and the developer wants a stronger model to look over the agent's finished work, test results included, before the job closes.

That matches the second valuable timing for the advisor tool, a Claude Platform beta (header `advisor-tool-2026-03-01`, type `advisor_20260301`) in which an executor model consults a higher-intelligence advisor model. On difficult coding and agent tasks, a final call belongs after file writes and test outputs are in the transcript.

Anthropic's suggested timing block for the executor's system prompt adds a precaution about saving first:

```text
When you believe the task is complete. BEFORE this call, make your deliverable durable: write the file, save the result, commit the change. The advisor call takes time; if the session ends during it, a durable result persists and an unwritten one doesn't.
```

For the simulator, the sequence is to write the planner, run the tests, commit, and then call `advisor()`. A session that drops during the consultation still leaves the commit in place.